**My auth server has to fetch whatever URL a stranger's MCP client hands it. How do I keep that from hitting my internal endpoints?**

The risk you describe is server-side request forgery (SSRF), and it comes with OAuth Client ID Metadata Documents because the client ID is a URL that the authorization server retrieves. SEP-991, the Model Context Protocol proposal created 2025-07-07, names four protections: validate URLs, cap the size of the response, time out requests, and rate limit outbound requests. For validation, check both the URL and the IP addresses it resolves to before starting the fetch, which stops a client from aiming your server at something like a private administration endpoint.